**Are all the Steadybit connector's tools about running experiments? I mainly want Claude to inventory our systems and flag risks.**

No, a group of eight tools in the Steadybit connector serves discovery and reliability insight. For seeing what exists in your Steadybit tenant, there are `list_environments`, `list_teams`, `get_service`, `get_target`, `get_target_stats` and `get_action`. Targets are the hosts, containers, Kubernetes workloads and cloud resources known to Steadybit, and actions are the chaos actions that teams may be allowed to use. For risk, the connector has `get_service_risk_report` and `get_reliability_advice`, matching its stated ability to pull service risk reports and reliability advice.